**Setting up an Enterprise custom role for people who use Claude Science on our cluster. Permissions for remote control versus SSH?**

The two connection methods need different sets. To use a server, lab machine, or cluster with remote control, the role needs **Claude Code**, **Claude Code cloud sessions**, **Claude Code remote control**, and **Computer access**.

Over SSH, the permissions break down by purpose:

* **Claude Code** and **Computer access** let members use **Add compute**.
* **Local code execution** lets them run Claude Science code.
* **Connect to SSH hosts** is needed if your organization had the standalone Claude Science app turned on.

These are in addition to the organization-wide **Remote Control** and **SSH** settings in **Organization settings > Claude Science**.